**Q: In the Go MCP weather server, which structs hold the data coming back from the weather service, and do they need `jsonschema` tags like the tool inputs?**

A: They carry `json` tags only. In the Model Context Protocol (MCP) tutorial's Go server, `jsonschema` tags appear on the tool input structs. The National Weather Service API responses are decoded into three groups:

- `PointsResponse` holds the `forecast` URL under `properties`.
- `ForecastResponse` holds `ForecastPeriod` entries with `name`, `temperature`, `temperatureUnit`, `windSpeed`, `windDirection` and `detailedForecast`.
- `AlertsResponse` holds `AlertFeature` entries, each with `AlertProperties`: `event`, `areaDesc`, `severity`, `description` and `instruction`.

The smallest one shows the pattern:

```go
type PointsResponse struct {
	Properties struct {
		Forecast string `json:"forecast"`
	} `json:"properties"`
}
```